A hobbyist who built a recipe-tracking plugin for Claude Code saves its database next to the plugin's own scripts, and he worries that the next version he ships will take his users' recipes with it. The plugin-dev toolkit's MCP (Model Context Protocol) server types reference confirms the risk: `${CLAUDE_PLUGIN_ROOT}` does not survive plugin updates, so data should not be stored there.

Data belongs in `${CLAUDE_PLUGIN_DATA}`, which does survive updates. It is one folder per plugin, shared by all projects, so the same database file is seen from whichever project a user has open. The reference's example runs the script from the first location and keeps the database in the second:

```json
{
  "local-db": {
    "command": "node",
    "args": ["${CLAUDE_PLUGIN_ROOT}/servers/local-db.js", "--db-path", "${CLAUDE_PLUGIN_DATA}/data.db"]
  }
}
```